**Q: I'm mocking the Claude API's file upload response for tests. From memory, the sample PDF shows `downloadable: true` and `scope` as a plain string. Right?**

Both are off. In the example response for Upload File (`POST /v1/files`, beta Files API), `document.pdf` has `downloadable` set to `false`, and `scope` is an object whose `type` is `"session"`. Its MIME type is `application/pdf`. The relevant portion reads:

```json
{
  "filename": "document.pdf",
  "mime_type": "application/pdf",
  "downloadable": false,
  "scope": {
    "id": "id",
    "type": "session"
  }
}
```

These values belong to that one sample upload. A complete mock would also include `id`, `created_at`, `size_bytes`, `type` and `expires_at`.